Eight "list" tools in the `accounting` group let Claude work with FreshBooks clients, a client's credits, estimates, expenses, invoices, items and services, payments, and recurring templates. Their exact names are `accounting__list_clients`, `accounting__list_credits_for_client`, `accounting__list_estimates`, `accounting__list_expenses`, `accounting__list_invoices`, `accounting__list_item_and_services`, `accounting__list_payments` and `accounting__list_recurring_templates`. They belong to the read-only FreshBooks connector in the Claude marketplace.